To check an organization's Messages API rate limits programmatically, send `GET /v1/organizations/rate_limits` to the Claude API. The response covers the organization's limits for the Messages API, while a workspace's limits are read from a separate path that contains the workspace ID. Among the beta Organization endpoints, this organization-level call is named List Organization Rate Limits.